A retired client phones his advisor and asks, "if rates rise, how does that affect my portfolio?" The advisor's drift table shows only where the household sits against its reference, which doesn't answer him. Step 2b (Portfolio Analytics) of the portfolio-rebalance-review skill, part of Anthropic's Claude for Financial Advisors plugin, is meant for this question and for ones like "is my equity too high?". It provides volatility and stress-test reads that say how much risk the allocation carries and what happens to it under stress. The reads come from a connected portfolio analytics platform, for example BlackRock Advisor Center, and the step is skipped when none is connected. The skill describes these results as additive to the portfolio platform's own figures pulled in Step 1 and never a replacement for them.